A finance partner at a company with a negotiated discount asks whether each run of their autonomous Claude agent has a spending cap, and whether that cap counts discounted or full prices.

The `anthropic_beta_deployment` data source in the Anthropic Terraform provider (`anthropics/anthropic`, public beta) answers both questions. Its read-only `budget` attribute is a spend ceiling stamped onto each session created from a Claude Managed Agents deployment, and it is absent when no budget is set. Inside it, `budget.limit.max_list_cost` is the maximum list cost a session may accrue. List price is used regardless of any negotiated discount, so the cap fires at or before the actual charge reaches it. The `amount` inside is in minor currency units, so "500" means $5.

```hcl
output "session_cap" {
  value = data.anthropic_beta_deployment.main.budget
}
```